An organization planning to reach Thomson Reuters CoCounsel Legal from Claude should know that this access is not guaranteed to continue unchanged. It can be modified, suspended, or withdrawn at any time, either entirely or partly, and no notice has to be given. The offering has pilot status, according to the Claude marketplace listing for the CoCounsel Legal connector.